**The `access_denied` description that points to one cause**

`the request cannot be approved for this organization` is an `error_description` that can accompany `access_denied` on an app's redirect URI in Claude Platform OAuth linked billing (beta). It says that the person selected an organization, and that this organization can't approve the app. No connection between the organization and the app's user profile is made. Ask the person to select a different organization.